Mounting an uploaded file into a session's sandbox does not consume more of your Files API storage limits, even though Claude Managed Agents (beta) makes a copy for the session. That copy is the session's own instance of the file, and the platform creates a fresh `file_id` to refer to it. A developer may therefore see one ID for the upload and another for the mounted instance.